An agent's `effort` setting in Managed Agents (beta) lives inside the `model` object, next to `id`. It selects one of five levels: `low`, `medium`, `high`, `xhigh` or `max`. Each level can be written as a plain string or wrapped in an object with a `type` key. A bare model string has no place for this setting, so the object form of `model` is required.

```python
model={"id": "claude-opus-5-6", "effort": "high"}
model={"id": "claude-opus-5-6", "effort": {"type": "high"}}
```